Before writing any code, the developer of a museum's docent-training app sketches how a request such as "make slides about the new ceramics wing" should end up as an attachment in a volunteer's inbox. Where does the deck come from, and which call delivers it?

With Agent Skills in the Claude Messages API (here Anthropic's pre-built `pptx` Skill, which requires the code execution tool), the path has four steps:

1. The Skill creates the file during code execution.
2. The Messages API response includes a `file_id` for every file created, located inside code-execution tool result blocks.
3. The app passes that ID to the Files API to download the actual file content.
4. The app saves the file locally or processes it as needed, which for this app means attaching it to an email.

Steps 3 and 4 belong to the developer's code. The same sequence applies to Excel, PDF and Word output.